**Clearing a PDF and a text doc from the same project**

*Experienced with REST, new to Claude's Compliance API. A project has `dashboard_mockup_v1.pdf` (`project_file`) and `requirements.md` (`project_doc`). Same delete endpoint for both?*

Use two endpoints. The PDF goes to Delete file, which handles both chat files and project files. The plain-text document goes to Delete project document, which removes a single document by ID. Both deletes are permanent.

The request pattern is shared by all the delete endpoints: method `DELETE`, the Compliance Access Key in `x-api-key`, and `anthropic-version: 2026-10-21`. Only the URL changes. The key needs `delete:compliance_user_data`, and the organization must be on Claude Enterprise. Delete file does not remove a copy of the file held in a chat's session in the cloud.